**The `/deploy-test` example command**

`/deploy-test` is the command that follows initialization in the state-carrying deployment example of `advanced-workflows.md`, in the command-development skill of Anthropic's plugin-dev plugin for Claude Code. It reads the state file, runs the tests, updates the state to 'tested', and points the user to the next command. The full order is `/deploy-test`, `/deploy-build`, `/deploy-execute`.

```markdown
---
description: Run deployment tests
allowed-tools: Read, Bash(npm:*)
---

Reading deployment state from `.claude/deployment-state.local.md`...

Running tests: !`npm test`

Updating state to 'tested'...

Tests complete. Run `/deploy-build` to continue.
```